# Questions and answers: effort and caching in computer use loops

Computer use lets Claude control a desktop through screenshots, mouse and keyboard. The `effort` answers below come from internal benchmarking of the `computer_20251124` tool version, which needs a beta header. The caching answers concern the newer `computer_toolset_20260801` toolset in the Claude API.

**Is disabling thinking the way to minimize output tokens?**
Not on Claude Sonnet 4.6 or Claude Opus 4.6 with `computer_20251124`. There, `effort` `low` spends fewer output tokens than no thinking at all. Fewer mistakes lead to fewer retries, which makes `low` well suited to cost-sensitive loops.

**What should those two models use ordinarily?**
The suggested default for Claude Sonnet 4.6 and Claude Opus 4.6 is `medium`, the setting with the best accuracy-to-cost ratio.

**Does `max` help with hard interfaces?**
On Claude Sonnet 4.6 and Claude Opus 4.6 it costs more tokens and doesn't improve accuracy on UI tasks, so avoid it.

**Is Claude Opus 4.7 different?**
Yes. With `computer_20251124`, its suggested default is `high`, while `low` is the choice for cost-sensitive or high-throughput workloads.

**Where does a prompt caching breakpoint go on the toolset?**
Put `cache_control` on the `computer_toolset_20260801` entry itself, which marks the toolset definition as the breakpoint:

```json
{
  "type": "computer_toolset_20260801",
  "cache_control": { "type": "ephemeral" }
}
```

**What happens to a breakpoint in the middle of a batch?**
A batch is a group of computer actions that Claude issues in one turn. Whichever `tool_use` or `tool_result` block of the batch carries the breakpoint, it applies at the batch's end.